**Q: Can an MCP server tell my client when a long-running task changes status? And do I then have to fetch the details separately?**

Yes to the first question, no to the second. With the MCP Tasks extension, a server can push status updates using `notifications/tasks`. Your client opts into them through the `subscriptions/listen` mechanism.

Every such notification carries the full task state. That removes the need for a follow-up `tasks/get` call, the request a client otherwise uses to look up a task by its `taskId`. You can act on the notification's contents directly. This depends on the server supporting notifications. Polling with `tasks/get` remains the default way to track a task.